Side-by-side tests of two Sonnet models on the Claude API may not start from equal settings. With effort left unset, the legacy model uses `high` and the current one uses `medium`. Adaptive thinking, in which the model chooses how much to think, is always on for the current model, a label the legacy one does not carry. The legacy model here is Claude Sonnet 4.6, and the current one is Claude Sonnet 5.6.